**I've got several memory versions in front of me and I'm hunting for some "latest" flag to tell me which one is live. Where is it?**

There isn't one. Memory versions have no flag that marks the latest one. The way to find it is through the memory itself: the `anthropic_beta_memory` data source in the Anthropic Terraform provider has a read-only attribute, `memory_version_id`, which is the ID of the memory version that holds the memory's current content. It has the form `memver_...`.

Compare each version's ID with `memory_version_id`. The version whose ID matches is the one that holds the current text of the memory, which is a text document at a path inside a memory store.